**Q: How many cached tokens do I lose by changing effort or tools halfway through an agent session?**

One measured case comes from Anthropic's August 24, 2026 triage-agent test on Claude Sonnet 5, which used the 5-minute prompt cache. The sessions began at low effort. Switching to the default effort at one point mid-session rewrote 39,000 cached tokens, and adding one tool at another point rewrote 60,000. A rewrite means that tokens already in the cache are written to it again rather than read from it. Together, the two changes, made at requests 12 and 17, cost $0.23 USD per session in cache re-writes, out of an average session cost of $0.95 USD at list prices. These figures come from five sessions of that one workload.